Maria manages the office of a small architecture studio, and her company pays for her Claude account through a Team plan. One afternoon she wondered what personal information Anthropic holds on that account and how she could see it. She searched the Claude Help Center and opened "How can I access the personal information that Anthropic has on my account?", an article dated March 16, 2026, filed under Team and Enterprise plans in the Security and compliance collection.

She expected numbered steps, but the article contains none. It refers readers to Anthropic's Privacy Center for more information. The Privacy Center is therefore the right place for Maria's question, and her next step is to go there and read what it says about accessing the personal information tied to her Claude account.